Pasting the same sentence into a new agent session has become a Monday ritual for the developer of a public library's catalog tool: "List the books overdue for repair." He wants that instruction delivered without him.

In Claude Managed Agents, a scheduled deployment (beta) starts sessions on a cron schedule, and its initial event is what sets each of those sessions to work. He stores the sentence once as a `user.message` in `initial_events`, passed to `client.beta.deployments.create(...)` in the Python SDK:

```python
initial_events=[
    {
        "type": "user.message",
        "content": [{"type": "text", "text": "List the books overdue for repair."}],
    },
],
```

Every session that the deployment creates begins from this event. At least one initial event is required, but it need not be a message: a `user.define_outcome` event is accepted in that role too.